Channel rules in Claude Tag apply a Bundle in many channels at once. Claude Tag read-only mode, which restricts manual changes in claude.ai and Slack, doesn't cover them. By setting a channel rule, a person can still give Claude a Bundle's access in a channel while the mode is on. The Claude Tag API is in beta and is available to Claude Enterprise organizations only.